The reader of a legacy Cowork plugin command is Claude rather than the person using the plugin, so its text is phrased as directives, such as "Provide specific line numbers, severity ratings, and remediation suggestions." Portability is handled separately: any reference to a plugin file goes through `${CLAUDE_PLUGIN_ROOT}`, which stands for the plugin directory. Both points appear among the key rules for `commands/` files in the create-cowork-plugin skill of Anthropic's knowledge-work-plugins repository.